**Q: How do I make a simple PDF from scratch in Python, just some text and a line? I'm following the `pdf` skill in claude-agent-sdk-demos.**

For basic creation, the `pdf` skill in Anthropic's research-agent demo uses the reportlab library's canvas:

```python
from reportlab.lib.pagesizes import letter
from reportlab.pdfgen import canvas

c = canvas.Canvas("hello.pdf", pagesize=letter)
width, height = letter

# Add text
c.drawString(100, height - 100, "Hello World!")
c.drawString(100, height - 120, "This is a PDF created with reportlab")

# Add a line
c.line(100, height - 140, 400, height - 140)

# Save
c.save()
```

`canvas` comes from `reportlab.pdfgen`, and the `letter` page size comes from `reportlab.lib.pagesizes`. Unpacking `width, height = letter` gives the page dimensions. `c.drawString` takes an x position, a y position such as `height - 100`, and the text. `c.line` draws the line, and `c.save()` writes `hello.pdf`.